`GET /v1/sessions`, part of the beta Sessions API, is the only Claude API endpoint that returns a `prev_page` field. The field holds the cursor for the previous page and is `null` on the first page. Either `prev_page` or `next_page` can be passed as the `page` query parameter to fetch the adjacent page:

```http
GET /v1/sessions?page=<prev_page value>
```